**Q: We're on Claude Opus 5.5 with the MCP connector, and I'm writing the QA plan for Claude Fable 5.2. How do I catch history-edit bugs ahead of launch?**

Run the prefix check failure test against Claude Opus 5.5, the model you use now (teams on Claude Fable 5.1 run it there). It finds mid-conversation changes to `system`, `tools` or earlier messages, which produce 400 errors on Claude Fable 5.2 once thinking blocks are sent back.

Then check whether you pin each MCP server's tool list. If you don't, add a second run against `claude-fable-5-2`. A tool list that shifts between requests counts as an edit for Claude Fable 5.2 thinking blocks, but not for Claude Fable 5.1 or Claude Opus 5.5 blocks, so only that run can reveal it.